**`linked_billing_required` when the profile points back at you**

`linked_billing_required` (`403`) applies to organizations that Anthropic has limited to billing customers, and it can appear even on a request that names a user profile. One reason is that the profile is linked to the very organization that owns your OAuth app. Claude Platform linked billing (beta) honors such a link only while the app's status is **Testing**. Outside that status, change the Claude API request so that it bills a customer's profile.